While tidying up CI configuration, Amara notices that one job runs on a machine with an unusual name. She would like every job on the same machine type and considers switching this one to match the rest. The job calls Claude.

In anthropics/claude-agent-sdk-typescript, the GitHub repository of the Claude Agent SDK, that line is deliberate. Jobs that call Claude have this setting:

```yaml
runs-on: ubuntu-24.04-firewall
```

A runner is the machine on which a GitHub Actions job executes, and `ubuntu-24.04-firewall` is a GitHub-hosted runner that filters the job's outbound network traffic. The repository's `CLAUDE.md` calls it the egress-firewall runner and says: "Do not move a job that calls Claude to another runner." Amara therefore leaves the `runs-on` line of this job as it is.